A 280-page statistical yearbook, printed in tiny type with wall-to-wall tables and maps, keeps failing in a newsroom's data tool. The developer is puzzled: the page count is under the 600-page maximum for a 1M-token context window, and the file was uploaded through the Files API, which lets a request reference it by `file_id`.

The page limit isn't the only constraint on Claude's PDF support. Dense PDFs, meaning many small-font pages, complex tables or heavy graphics, can fill the context window before they reach the page limit. Requests with large PDFs can also fail short of that limit, even when using the Files API.

The first thing to try is splitting the yearbook into sections, such as one per chapter, and sending each in its own request. For large files, downsampling the embedded images can also help, because each page is processed as an image.